A logistics coordinator wants to speak her shipment notes into other programs on the computer that her employer set up. Voice typing with Claude is off on that machine, and she can't tell why. She learns that the computer has a Claude device policy.

That policy explains it. Quick write, the beta feature of Claude Desktop announced on December 17, 2026, lets users dictate with Claude into other apps. On a computer with a Claude device policy, quick write stays off until an admin turns it on. The usual starting point for a user is Settings > Desktop app, where Dictate anywhere sits under Quick write, but on her computer the admin's action is required. Her next step is to ask the admin to turn quick write on.